Claude builds a travel itinerary in two stages. It first searches the web for current recommendations and filters what it finds through the user's own criteria, picking out the architecture styles, food experiences and museums that person cares about instead of compiling a comprehensive attraction list. It then assembles a day-by-day plan with realistic timing, actual walking distances and backup options. The result comes in an editable format, so it can be updated as plans change.